The incident checklist at an online chess academy has a final step: "status shows `paused`, close the ticket." A developer reviewing it after a game-analysis agent misbehaved wonders whether that step is enough.

It isn't. On a self-hosted Claude Managed Agents server, `paused` covers only what the server has recorded about the agent's own sessions. The status is therefore not evidence that every process has ended, and some work can continue after it appears. For example, a sandbox whose worker lost contact with the server can outlast `paused`.

She adds a step after the status check: look at which containers or pods are still running. A pause can't stop a compromised sandbox, so the checklist also needs a step for stopping a leftover sandbox directly when one is suspected.